Break-even between the 5-minute and 1-hour durations of Claude's prompt cache, computed from token counts, falls near 1 paused turn in 30 on Claude Sonnet 5.5 and Claude Opus 5.5. Prices place it in the same range for other models. The recommended trigger for choosing the 1-hour duration, 1 turn in 20, therefore carries a margin. Measured on Claude Sonnet 5.5, the two settings cost about the same at 1 in 20, within run-to-run variation, and the 5-minute setting cost 54% more at 1 in 10.